**I see `nbf`, `jti`, `auth_time` and sometimes `nonce` in ID tokens from signing in with Claude. What does each tell me?**

`nbf` marks the moment before which the ID token isn't valid, and `jti` is an ID unique to that token. `auth_time` records when the person most recently authenticated to Claude. It's the claim to read for login recency, because `prompt=login` and `max_age` don't make the person sign in to Claude again.

`nonce` echoes the random value you put in the authorization request, which explains the "sometimes": send none and the claim is missing. If you do send one, check it. ID tokens from a refresh include neither `nonce` nor `auth_time`, so skip the nonce check on those. Signing in with Claude is a beta feature.